**Sender rules in contact-actions**

The Common Room contact-actions skill sets out who a run needs as sender or owner. Enrollment in Apollo, HubSpot, Groove, Nooks, Outreach, Salesloft or Gong needs a sender. Zoom Engage sends as the seller by default. A Salesloft AI email task needs the Salesloft user whose queue gets it. HubSpot workflows take no sender. When export_to_crm targets Salesloft or Outreach, it needs the Salesloft user or Outreach mailbox who will own the people.